An online seed and bulb exchange wants a refresh token for each member who signs in with Claude. Its developer figures that the moment someone adds the exchange's connector in Claude is a convenient time to ask, since a sign-in happens there anyway.

That is the wrong place. With signing in with Claude, a beta service on Claude Platform, the sign-in request sent during the connector flow leaves `offline_access` out of `scope`. A new sign-in that includes it can end the refresh token that the product holds for that person, so a member who connects the connector could cost the exchange a token that it already had. The exchange gets its refresh token by requesting it when the member signs in from the product itself, and keeps the connector's request to `auth.claude.com` free of that scope.